**How to Teach Claude a Firm's Way of Working**

These steps follow what Anthropic's legal industry guide says about skills, subagents and plugins for Claude.

1. **Pick work that follows a standard format.** Skills are reusable, encoded workflows that teach Claude to complete a specific task repeatably, and Anthropic says standardized work is their best use. A skill for reviewing non-disclosure agreements (NDAs) can capture the firm's playbook and fallback positions. A citation skill can enforce Bluebook or a local format.

2. **Check what already exists.** Anthropic has pre-built skills for creating PDF, Word, Excel and PowerPoint files.

3. **Write the skill.** Firms can build their own. A simple one is written in Markdown and needs no code, and a more advanced one can include executable scripts.

4. **Upload it.** Simple or advanced, a skill is uploaded in Claude.ai settings, in Claude Code or through the API.

5. **Decide whether the job calls for a subagent instead.** A skill tells Claude how to do something. A subagent is a narrowly scoped helper agent that Claude can delegate to mid-task. It runs in its own context window, has its own system prompt and tool access, finishes one bounded job and reports back. Checking a citation, extracting a clause and auditing defined terms are typical jobs.

6. **Consider starting from a plugin.** A plugin is an installable package of skills, subagents and connectors for a practice area. The ones Anthropic builds are open source, so a firm can install them as shipped or fork them to swap in its own playbooks and add approval workflows. Partner plugins are the other kind, and they bring specialized data and provider-built skills into Claude.